The default `Anthropic` import of `@anthropic-ai/sdk` exposes the exception classes that the Claude TypeScript SDK throws, so no second import is needed to handle errors. Inside a `catch` block, an `instanceof` test against one of those classes identifies the failure. Matching strings in the error message should never be used for this purpose.

```typescript
import Anthropic from "@anthropic-ai/sdk";

const client = new Anthropic();

try {
  const response = await client.messages.create({
    model: "claude-opus-5-6",
    max_tokens: 16000,
    messages: [{ role: "user", content: "What is the capital of France?" }],
  });
} catch (error) {
  if (error instanceof Anthropic.RateLimitError) {
    console.error("Rate limited - retry later");
  }
}
```